**Showing context window usage in the Claude Code status line**

Displaying how much of the context window is used, and how much remains, was made easier in Claude Code 2.1.6. The release did this by extending the input that the status line receives with a pair of percentage fields. They are named `context_window.used_percentage` and `context_window.remaining_percentage`.